**Threadsafe means fork-safe too, right?**

*I read that the Claude client for Ruby is threadsafe, so I've been calling `fork` whenever I like while other threads are talking to the API. Same guarantee, isn't it?*

These are two separate guarantees. An `Anthropic::Client` instance in the Anthropic Ruby SDK is threadsafe, so several threads can use it. Fork safety comes with a condition: the client is fork-safe only when it has no in-flight HTTP requests, meaning requests that have started and not yet finished. Forking while another thread is mid-request falls outside that condition. Arrange the code so that `fork` runs before any requests begin or after the outstanding ones have completed.